**Supplying code and credentials for the Java MCP chatbot**

Before the Java Spring AI chatbot for the Model Context Protocol (MCP) is built, it needs a local copy of the code and two secrets in the shell environment. The code is fetched with `git clone https://github.com/spring-projects/spring-ai-examples.git`, and the working directory is `spring-ai-examples/model-context-protocol/web-search/brave-chatbot`. One secret is the Anthropic key for Claude and the other is the Brave Search key, and each has to be kept secure. They are exported under these names:

```bash
export ANTHROPIC_API_KEY='your-anthropic-api-key-here'
export BRAVE_API_KEY='your-brave-api-key-here'
```